A configuration file that contains a Claude Fable 5.1 model ID starting with `anthropic.` or `global.anthropic.` reveals which platform it targets, because only one provider's IDs for this model carry a prefix. The shorter form, `anthropic.claude-fable-5-1`, is the ID on Amazon Bedrock. The longer form, `global.anthropic.claude-fable-5-1`, is the ID on Amazon Bedrock (bedrock-runtime). A developer setting up Claude Fable 5.1 on Bedrock picks between the two strings according to which of those two options the application uses.